The login page of a developer's own app or website can offer Claude as a way to sign in. Anthropic made this possible in addition to plugin sign-in, where Claude is added as an option for plugins that connect Claude to apps and tools. Both uses belong to Sign in with Claude, which Anthropic announced as a beta on December 16, 2026.